**Q: Where does the S&P Global earnings preview skill get its data?**

A: From exactly two places. The `earnings-preview-single` skill, part of the partner-built S&P Global plugin in Anthropic's `anthropics/financial-services` repository, allows only the Kensho Grounding MCP, called through `search`, and the S&P Global MCP, called through `kfinance`. MCP is the open standard that the plugin's skills are built on. The skill marks this restriction "ZERO EXCEPTIONS". Each piece of information in the report has to trace back to either a `kfinance` function call or a Kensho `search` call, and anything that cannot be sourced to one of the two must be left out of the report.